Anyone coding from memory might assign F32.9 to a note that documents "depression, unspecified." Since 2022 the ICD-10-CM code for that diagnosis has been F32.A, according to the clinical-note coding skill in Anthropic's healthcare plugin. The example shows that even a frequently used code can fall out of date, because code sets change every October. It appears in the lookup step of the icd10-cm-skill (anthropics/healthcare repository), where Claude is told to rely on the ICD-10 Codes connector instead of recall.